**A conversation between two engineers the day before accepting the EFS terms**

Priya and Tomás run an organization on Claude Platform on AWS and are about to accept the terms for Enterprise Frontier Safeguards (EFS), which is in beta.

**Tomás:** We're planning EFS for one new workspace, so I assume everything else stays as it is.

**Priya:** It doesn't. Acceptance turns on the Compliance API for the whole organization, and it starts recording activity. Any other eligible organization linked to our Verification Portal profile gets it as well.

**Tomás:** Does anything change for admins?

**Priya:** An Organization Admin becomes able to turn off Anthropic Human Review.

**Tomás:** What about request data? I thought copies only mattered once we connected our own bucket.

**Priya:** Getting access is what matters. From then on, workspaces configured to retain data may keep copies of our API requests and responses. That covers workspaces on Anthropic-managed storage as well as those on our bucket.

**Tomás:** Then we could change the retention settings next month and clear them out.

**Priya:** Reconfiguring the workspace or the organization afterward doesn't remove copies that were already kept.

**Tomás:** Can we at least open those copies whenever we like?

**Priya:** Only in two situations. One is that we connect **Safety Case and Transcript storage**. The other is that Anthropic flags a copy for our review.

**Tomás:** So today I'll list which workspaces retain data and which organizations are linked to the portal profile.